A freelance developer has finished a demo for a bookshop client and wants to remove the demo agent's saved memories straight from her terminal. Writing a program for a one-time job feels excessive.

A single curl command against the Claude API's beta Delete a Memory Store endpoint does it. She sets `MEMORY_STORE_ID` to the store's `memstore_...` ID and `ANTHROPIC_API_KEY` to her key, then runs:

```bash
curl https://api.anthropic.com/v1/memory_stores/$MEMORY_STORE_ID \
    -X DELETE \
    -H 'anthropic-version: 2026-10-21' \
    -H 'anthropic-beta: agent-memory-2026-07-22' \
    -H "Authorization: Bearer $ANTHROPIC_API_KEY"
```

`-X DELETE` sets the method, the store's ID ends the URL, and the API key travels as a bearer token. Printing the variable first is a sensible check, because the deletion is irreversible and takes all of the store's memories and memory versions with it. A 200 response confirms the result with `"type": "memory_store_deleted"`.